A solutions engineer will show the product live on Tuesday and submit a written bid to the same large customer on Friday. She asks whether the two should sound alike. According to the Tone-by-Context Matrix in the guideline template of the Brand Voice plugin, built by Tribe AI for Claude Cowork, they share one setting and differ in two. The matrix rates each context on formality, energy and technical depth. A demo or presentation is set at medium-high formality, high energy and high technical depth, under the key principle "Show, don't just describe". An enterprise proposal is set at high formality, medium energy and high technical depth, under "ROI and precision". Technical depth stays high on both days, while Friday's document is more formal and carries less energy than Tuesday's demo.